**Told Claude Opus 4.8 to "make it clean and minimal" to escape the beige look. Now every run gives me the same new palette. Why?**

The default house style of Claude Opus 4.8, cream backgrounds with serif display type, is persistent. Generic instructions like "make it clean and minimal" or "don't use cream" tend to move the model onto a different fixed palette instead of producing variety, which is what you're seeing.

Two approaches work reliably. The first is to specify a concrete alternative, since Claude Opus 4.8 follows explicit design specs precisely. The second is to have the model propose options before building, which breaks the default and yields meaningfully different directions across runs. For run-to-run variety, the second one addresses your complaint directly.